The `daily-production-report` skill in Anthropic's Claude for Manufacturing plugin holds that "trend beats snapshot" in a morning production report. Its example uses OEE, the equipment measure it reports with availability, performance and quality shown separately: a 68% OEE that was 61% last week is a different conversation from one that was 74%. The skill also warns that week-over-week movers showing only OEE have missed the number the plant manager looks at first.